Reviewing logs for a lab protocol assistant, a developer found follow-up turns where the model named in the request never appeared. A backup model had answered, with no sign of a decline. This is sticky routing, part of server-side fallback on the Claude API (beta, header `server-side-fallback-2026-07-01`), the feature that retries refused requests on another model. After a fallback model answers in a conversation, later requests for that conversation go directly to it, provided they set `fallbacks`. The requested model is skipped: it doesn't run, nothing is billed for it, and only the fallback model's rate limits are touched.

Such a turn is easy to recognize. `content` has no `fallback` block, and `usage.iterations` has a `fallback_message` entry with none for the requested model. The routing is best effort, so any later turn may come from the requested model again.